Claude can call web fetch from inside code execution, where the code consumes the fetched result. Once that code execution call has completed within the same response, a developer can decide how the underlying fetch result blocks show up in what the Claude API returns. Unless told otherwise, the tool uses `"full"`. The choice is made with `response_inclusion`, a web fetch parameter that needs tool version `web_fetch_20260318` or newer.